**Q: So once Code Review is on, Claude blocks bad PRs and commits the fixes for us, right?**

It does neither. Code Review, the managed service on Team and Enterprise plans that reviews pull requests through the Claude GitHub app, only posts findings. It never approves a pull request, never blocks one, and doesn't push fixes.

Claude flags problems in inline comments, and a human makes the judgment call. When you agree with a finding, you fix the code and push it yourself. If you want Claude to push commits on a pull request, that is a job for the Claude Code GitHub Action, `anthropics/claude-code-action@v1`, which you set up in your own workflow.